**Q: My agent summarizes fresh news daily, and launch-your-agent saved a file called `evals/case-01/expected.md`. So that's now the permanent correct answer?**

No. For fresh-data recurring tasks such as news, raises or monitoring, golden answers age out by design, so the launch-your-agent skill treats the Outcome rubric (the criteria the Claude Managed Agents grader scores each session against) as the eval.

The file `evals/case-01/expected.md` holds that day's first verified output, saved at close. It serves as the regression baseline for the next agent version, and the skill states that it is not a permanent golden answer.